**I read the theme once at startup in my MCP App. When someone flips Claude to dark mode mid-conversation, how do I hear about it?**

`getHostContext()` on the `App` class from `@modelcontextprotocol/ext-apps` gives you the initial context once `connect()` resolves. Later updates, such as the user toggling dark mode, arrive through the `hostcontextchanged` event. Register that listener before you connect so an early update isn't missed:

```ts
app.addEventListener("hostcontextchanged", (changed) => {
  if (changed.theme) applyDocumentTheme(changed.theme);
});

await app.connect();
const initial = app.getHostContext();
```

Each update carries only the fields that changed, so check that a field is present before using it. `applyDocumentTheme`, from the same package, sets `<html data-theme>` and the root `color-scheme`.